### Effort cheat sheet?

*Need the levels in order for a team wiki. Claude API, adaptive thinking.*

Effort sets how often and how deeply Claude thinks under adaptive thinking, the mode in which it determines for each request whether to reason. From least thinking to most:

1. `low`: as little as possible, with thinking skipped where speed matters most.
2. `medium`: a moderate amount, and routine questions can get none.
3. `high`: thinking on most requests that gain from it, and deep thinking on complex ones.
4. `xhigh`: readier and deeper than `high`, intended for long exploration.
5. `max`: the readiest and deepest, with length limited only by `max_tokens`.

Add one warning to the wiki: none of the five levels guarantees a thinking block.